An empty pair of parentheses is correct when Python code creates the client for Claude Models on Google Cloud (Anthropic managed), because the project and workspace ID are read from environment variables that you set beforehand.

```python
from anthropic import AnthropicGoogleCloud

client = AnthropicGoogleCloud()
```

These lines replace `from anthropic import AnthropicVertex` and `AnthropicVertex(project_id=project_id, region=region)` in code written for Claude Models on Google Cloud (Google managed). Apart from model IDs and unsupported features, your Messages API calls carry on unchanged through `AnthropicGoogleCloud`.